**Design note: why the video pipeline is a chain of steps**

*Context.* Our marketing tool creates short videos and posts them to social media, with Claude doing the language work. We considered describing the entire job in one complex prompt and chose a chaining workflow, in which smaller tasks run in a set sequence.

*Structure.* In a chain, the input moves through the processing tasks in order, first task, second task, third task and so on, and the final output appears only after the last one. Our version has six stages. It begins by finding related trending topics on Twitter. Claude then picks the most interesting of them, researches it in a separate request, and writes a short-format video script in another. An AI avatar and text-to-speech turn the script into a video, and the final stage posts that video to social media.

*Which stages call Claude.* Only the second, third and fourth stages do. The pattern permits this mix, since a chain can optionally include non-LLM processing (work that involves no large language model) between tasks. Not every step has to be a Claude request, so we are also free to insert plain code between the Claude stages, for instance to tidy the research notes before scriptwriting starts.

*Cost of the decision.* Three Claude requests plus the surrounding stages appear to be more work than a single prompt. We accept that because chained requests often turn out more reliable results than cramming everything into one complicated prompt.